**Questions and Answers: Gradient Labs' Model Choice, Pricing and Vision**

*Why did Gradient Labs pick Claude?*
Gradient Labs, which automates customer support for financial institutions, assessed multiple AI models before choosing Claude for the majority of its platform. Dimitri Masin of Gradient Labs said that Claude generated more natural, human-like and authentic responses than other models. Anthropic's case study reports this view without specifying a model version. Claude became the primary choice for three jobs: formulating responses, classifying intent and reasoning over the company's knowledge graph.

*Which functions matter most?*
Claude handles the two most critical ones. The first is understanding customer queries in the context of the knowledge graph in order to give accurate responses. The second is executing standard operating procedures (SOPs), which Masin described as "determining the next appropriate steps and utilizing relevant tools."

*How does Gradient Labs charge?*
Its pricing is outcome-based, with tiers for more complex resolutions. The model lines up the company's incentives with what its customers want, which is higher automation rates. Anthropic's case study called the pricing profitable and said it enables teams to automate complex resolutions.

*What role remains for human agents?*
Masin described a division of labor: "AI handles the repetitive and often tedious aspects of customer support, freeing human agents to focus on more complex issues and providing exceptional, above-and-beyond service, similar to the early days of Monzo." Gradient Labs envisions human agents concentrating on complex, relationship-building work.